**Getting progress text out of thinking blocks**

For progress updates from Claude to arrive as text a person can read, a request needs two pieces. One is the beta `thinking-display-updates-2026-08-18`. The other is adaptive thinking with its display set to updates. Every non-empty `thinking` block returned under those settings is a progress update, which this Python SDK snippet prints:

```python
response = client.beta.messages.create(
    model="claude-opus-5-6",
    max_tokens=16000,
    betas=["thinking-display-updates-2026-08-18"],
    messages=messages,
    thinking={"type": "adaptive", "display": "updates"},
)
for block in response.content:
    if block.type == "thinking" and block.thinking:
        print(f"[update] {block.thinking}")
```

The parameter value that produces this behavior on the Claude API is `"display": "updates"`.